**Raw JSON for a known field in the Anthropic Go SDK**

*I've used `ExtraFields` in the Anthropic Go SDK to read response keys that have no struct field. Now I want the raw JSON for the message ID, which the struct already has. Same map?*

Use a different accessor for that. `ExtraFields` is for properties that the response struct doesn't define. When the struct does define the property, it has its own entry under the struct's `JSON` member, and you call `Raw()` on that entry to get the raw JSON as a string. For the ID on a `message` returned by `client.Messages.New()`, the call looks like this:

```go
rawID := message.JSON.ID.Raw()
fmt.Println(rawID)
```

Other defined properties follow the same pattern: find the matching entry under `message.JSON`, then call `Raw()`.